A comparison of Bull/Base/Bear cases (chart_14) is paired with an operating metrics dashboard (chart_13) under the report heading Scenario Analysis. A market share breakdown (chart_17) is paired with competitive benchmarking (chart_18) under the heading Competitive & Market. All four count among the 25 required charts that Task 4, Chart Generation, assigns in the initiating-coverage skill of the equity-research plugin in anthropics/financial-services.